At a regional grocery distributor, outbound traffic passes through a company forward proxy. A developer connecting Claude to the warehouse tools starts with her usual snippet, which sets three proxy variables and a long exclusion list of internal hosts.

An MCP tunnel in Claude Enterprise needs less than that. When the network has a forward proxy, two components get its address: the setup component and the tunnel client. Both read it from the `HTTPS_PROXY` environment variable, and the value begins with `http://` despite the variable's name, as in `http://proxy.example.corp:3128`.

She removes `HTTP_PROXY`, which must not be set. She can drop `NO_PROXY` as well. Only connections to Anthropic travel through the forward proxy, so the warehouse's MCP servers need no exclusion. On a network without a forward proxy, this configuration is skipped entirely.